Delete Connector Request Block is a beta endpoint of the Claude API, so every request to `DELETE /v1/organizations/connector_request_blocks/{directory_connector_id}` must carry this header:

```
anthropic-beta: ce-connectors-2026-09-16
```

Leaving the header out produces a `404`, exactly as if the endpoint did not exist. The endpoint removes an organization's block on requests for one directory connector. It is part of the Connectors API, which is open to Claude Enterprise organizations only and closed to organizations with HIPAA readiness enabled.